Two surprises hit an intern at a weather-alerts startup who is scripting a sprint review. He set a start date two weeks back and got one day of Claude Code data. Then he ran a session himself, queried again five minutes later, and saw no trace of it.

Both results match how the Claude Code Analytics API works. Despite its name, `starting_at` doesn't open a range: it is a UTC date, and the response covers that single day only. A two-week sprint takes fourteen dates, each requested separately from `/v1/organizations/usage_report/claude_code`, for example `starting_at=2025-09-08`, then `starting_at=2025-09-09`.

The missing session is a matter of data freshness. Metrics become available with up to a 1-hour delay, which exists for consistency, so very recent activity may not appear yet. These requests go to the Claude API and need Admin API credentials.